**People keep saying "guardrails" when we discuss classifying our Claude catalog search. Isn't a carefully written prompt a guardrail?**

Not for this purpose. When you classify an offering on Claude Platform for Enterprise Frontier Safeguards (EFS), or for zero data retention on certain models, guardrails are how your product enforces the limits of a non-promptable offering. The classification rests on two questions: can end customers instruct Claude in their own words, and can they get back whatever they ask for? A "no" to either one makes the offering non-promptable, but only when the product enforces that limit.

A system prompt by itself doesn't meet that bar, however well it's written. For your catalog search, the product has to ensure that shoppers receive only what it allows, such as listings from your catalog.